**Seven bouncer targets for CrowdSec with Claude**

A CrowdSec user who needs a bouncer deployed for nginx, traefik, caddy, haproxy or apache can ask Claude for help, and so can one who needs it for iptables or nftables. Those seven names make up the bouncer list given in the Claude marketplace for the operational skill that handles this deployment, the plugin called CrowdSec.